**OAuth mix-up attack (in MCP)**

An OAuth mix-up attack is one in which an attacker causes a client to associate an authorization response with the wrong authorization server. The possible results are token leakage and privilege escalation. SEP-2468, a Model Context Protocol (MCP) proposal created on 2026-03-25, treats it as a realistic threat to MCP because the protocol increasingly operates in environments where multiple authorization servers, identity providers and intermediaries coexist. The proposal's defense is the issuer (`iss`) parameter in authorization responses.